`git.allowed_push_refs` is the part of the Git configuration that you leave out when agents in self-hosted Claude Managed Agents should have read-only access. The host still has to appear in `git.allowed_hostnames`, since sessions can use only allowed hosts. A settings file for read-only use of GitHub looks like this:

```yaml
git:
  allowed_hostnames:
    - github.com
```

With no push refs listed, agents can clone from the host but have no branch to push to.